A team building a contract-review product in August 2025 splits huge merger files into pieces because they overflow the model's input. They use Claude Sonnet 4, and their customers are spread across the Claude API, Amazon Bedrock, and Vertex AI. They want to know where a much larger input is possible.

A context window is the amount of text, in tokens, that a model can work with at once. Beta support for a 1M token context window in Claude Sonnet 4 launched on August 12, 2025, on the Claude API and Amazon Bedrock. Vertex AI gained the 1M token context window on August 26, 2025. That same day, rate limits on the 1M window for Claude Sonnet 4 were increased on the Claude API. From August 26, all three deployments had the larger window available.